# How to start an outcome-driven Managed Agents session with one request

In Claude Managed Agents, an outcome-driven session is one whose work is set by a `user.define_outcome` event carrying a `rubric`. You do not have to create the session and then send that event as a second step. The event can travel inside the create request.

1. **Have the prerequisites ready.** Session creation needs an existing agent for the `agent` field and an environment ID for `environment_id`.

2. **Put one `user.define_outcome` event in `initial_events`.** Include exactly one, because a second outcome event in the same list makes the request fail with a 400.

3. **Give the event its `rubric`.** An outcome event with no `rubric` is also answered with a 400.

4. **Add `user.message` events if the agent needs more input.** These are the only other type the array accepts, and the array holds 50 events at most. Leave out `system.message`: it works in a scheduled deployment's `initial_events` but not in a session's.

5. **Count documents and bytes.** File-sourced `document` content blocks are counted over the entire list rather than per event, and more than 100 of them produces a 400. A request body larger than 32 MB produces a 413.

6. **Send the create request and read `status` on the response.** Because the list is non-empty, the agent loop starts within this call and the session is created as `running`. Do not wait for a change from `idle` to `running` as the sign that work began. The session skips `idle` at creation, so such a wait lasts forever.